After a game studio's engineer allowed one new address range so that Claude could reach a build server, the existing bug-tracker server at a `10.x` address became unreachable. Nothing about the bug tracker had changed.

The cause is how `upstream.allowed_ips` works in `mcp-proxy`, the proxy in the Claude Enterprise MCP tunnel stack that connects to MCP servers. This field lists the IPv4 addresses or ranges that the proxy can connect to. Its default is `10.0.0.0/8`, `172.16.0.0/12`, and `192.168.0.0/16`. Setting the field replaces that whole default list instead of adding to it, so the engineer's single entry removed `10.0.0.0/8`.

The list must also name each private range that the other MCP servers use:

```yaml
upstream:
  allowed_ips:
    - 10.0.0.0/8
    - 100.64.12.0/22
```

Here the second entry stands for the build server's range. The engineer then applies the change.